What an account owes for the Claude API follows from what it actually used in the month. The currency is always USD, and payment can be made by credit card or through invoicing. A developer who wants to follow consumption, for example after launching a new feature that calls Claude, can use the usage tracking in the Claude Console at platform.claude.com.